Thomson Reuters deployed different Claude models across its product suite after selecting Claude in Amazon Bedrock. Anthropic's case study says it used Claude 3 Haiku for rapid processing and Claude 3.5 Sonnet for more complex analysis. The company also implemented prompt caching, a Claude feature, for efficient processing. CTO Joel Hron said, "We've been able to leverage a number of Claude's features, such as prompt caching, for features we've been deploying."